A higher spend cap is sometimes not all that a responder needs: the incident may also call for broader access in the Claude Enterprise organization. Prepare for this in advance with an incident-responders group whose custom role carries that access. Membership is temporary, lasting only while the incident is open. With the group already in place, one Python SDK call in the beta namespace, `rbac_groups.members.add`, enrolls the person, and the result confirms the `user_id` and `rbac_group_id`.

```python
client = anthropic.Anthropic()

membership = client.beta.organization.rbac_groups.members.add(
    "rbac_group_01UvWxYzAbCdEfGhIjKlMn", user_id="user_01AbCdEfGh"
)

print(membership.user_id, membership.rbac_group_id)
```